**How to prepare a Claude API project that uses Claude Opus 4.8**

Claude Opus 4.8 is a legacy model that remains available. Before committing a project to it, settle its identifier, its cost and its lifetime.

1. **Confirm the model ID.** A model ID is the string that identifies the model on a platform. It is `claude-opus-4-8` on the Claude API, `anthropic.claude-opus-4-8` on Amazon Bedrock, and `global.anthropic.claude-opus-4-8` on Amazon Bedrock (bedrock-runtime). To learn how IDs, aliases and pinned snapshots work, read the page titled Model IDs and versioning at https://platform.claude.com/docs/en/about-claude/models/model-ids-and-versions.

2. **Estimate the cost.** Base prices for Claude Opus 4.8 are $5 per million input tokens and $25 per million output tokens. Batch API requests are 50% off, and a cache read on this model costs $0.50 per million tokens. Cache read prices differ by model. The complete price list, with batch discounts and prompt caching rates, is the Pricing page at https://platform.claude.com/docs/en/about-claude/pricing.

3. **Check the retirement commitment.** Claude Opus 4.8 is listed as Active (legacy), with retirement not sooner than May 28, 2027. Open https://platform.claude.com/docs/en/about-claude/model-deprecations, the Model deprecations page, to see the lifecycle status and the retirement commitment of each Claude model, including any that you might move to.

4. **Weigh the current model.** Anthropic suggests that users of Claude Opus 4.8 consider migrating to Claude Opus 5.6, the current Opus model, priced at $4 for input and $20 for output per million tokens.